# Questions and answers: when Claude Code's classifier charge notice appears and reappears

**What is being checked in auto mode?**
Before actions such as shell commands and network requests run, a classifier checks them. Where server-side checks are on, most of that checking is done by the server as part of the session's own model requests. The classifier charge notice, ending in "this session isn't eligible", signals that those server checks aren't reaching the session.

**I pressed Enter. Will the notice return?**
Not in the same session. If it named an LLM gateway, it also stays away on that machine for 24 hours after you acknowledge it.

**I pressed Esc and the notice came back. Why?**
Esc and Ctrl+C only cancel: the paused action doesn't run and the current turn ends. Auto mode is still active, so Claude Code shows the notice again ahead of the next checked action.

**How do I get out of auto mode?**
Respond to the notice, and then use `Shift+Tab` to change the permission mode.

**Where do I find the notice when I use `-p`?**
Look on stderr. If you use `stream-json` output, look for a `system` warning message. Agent SDK applications can read that message from the message stream.

**My `-p` run printed no notice today. Is that possible?**
Yes. For 24 hours after you acknowledge a notice that names a gateway, Claude Code can leave out the notice's text on that machine.